**Q: A blog post and a user's bug report both say the Claude API rejects a certain parameter. That should be enough for me to say so in an error message in the TypeScript SDK, right?**

It is not enough. The `CLAUDE.md` contributor guide in anthropics/anthropic-sdk-typescript requires a claim such as "the API rejects X" to be checked against the official API docs before you write it down. The rule applies in three places: a comment, an error message and a PR.

The guide rules out both of the things you found, in these words: "A third-party page or a bug report isn't a source." Look the behavior up in the official API docs first, and only then write the message.